A consultancy that builds Slack tooling for theater companies is quoting a job: manage Claude's settings from code and keep staff from changing them by hand. Before estimating, the developer needs to know whether the client qualifies and how mature the feature is.

The feature is Claude Tag read-only mode, an organization setting that stops most manual Claude Tag changes in claude.ai and Slack. It is documented as part of the Claude Tag API, which is in beta and available to Claude Enterprise organizations only. His first question to the client is therefore whether it is a Claude Enterprise organization.

The API's beta header is:

```
experimental-claude-tag-2026-10-21
```

The mode itself is not switched through the API. An organization owner at the client turns on **API / Terraform read-only mode** on the **Advanced** tab of Claude Tag's **Slack** page in claude.ai, so the quote should include that person's involvement.